Taking an issue for oneself needs only the M key, and starting a comment needs only C, which focuses the comment input. E edits the summary, while A, L and P open the assignee, labels and priority dropdowns respectively. Escape closes the panel. These single-key commands are the keyboard shortcuts for the issue detail panel of Canopy, a JIRA-like project management app, as its build plan (`prompts/canopy/BUILD_PLAN.md`) defines them in Anthropic's archived GitHub repository anthropics/riv2025-long-horizon-coding-agent-demo.